A contract lab coordinator sorts incoming files from clients. Some are plain microplate readouts and others are antibody assays with standards, and she wonders how software could recognize each kind.

The instrument-data-to-allotrope skill in Anthropic's Bio-Research plugin attempts to identify instrument type from file contents, with a pattern for each. For plate readers in general it looks for well identifiers in the A1-H12 pattern, for "Plate", "Well" and "Sample" columns, and for a block-based structure with metadata headers. For ELISA files it looks for standard curve data with concentrations, OD or absorbance readings, and classification of entries as sample, blank or standard. The plate reader pattern rests on layout, meaning wells, columns and blocks, while the ELISA pattern rests on assay content such as the standard curve and the blank and standard labels.